An airline caterer changes menus every quarter and wants old conversations cleared together with the menu cards that Claude generated in them. On Claude Enterprise, the Compliance API does this with one read and a set of deletes.

First, while the chat still exists, call Get chat messages and collect every `claude_file_` ID from `generated_files` and from `files` on assistant messages. These IDs are not returned once the chat is deleted, and the response might not include every file that remains.

Second, pass each ID to Delete file, either before or after the chat delete. A 404 comes back for a file that is already deleted. Delete file removes a file even when another chat or project uses it, so a card reused in next quarter's project would permanently go too. The key needs `read:compliance_user_data` and `delete:compliance_user_data`.